A fifth-grade teacher running short on time asks whether the writing can be skipped after a lab, and whether a one-line answer from a student is enough. Under the science reference of Anthropic's `k12-lesson-plan-creation` skill, the answer to both is no. Claim-Evidence-Reasoning (CER) writing is a non-negotiable in every grades 3–5 lesson that involves investigation, and the lesson structure gives it a 10-minute phase in which students write a structured response in that format. A response counts as complete only when it includes evidence from the investigation and reasoning that connects the evidence to a science idea. A student who states a correct claim but cites nothing from the lab, or who lists data without that connecting reasoning, has not finished the response.